**Troubleshooting: a custom skill upload conflicts on the second run**

*Applies to:* custom Skills uploaded with the Anthropic Python SDK, as in the Claude Cookbook tutorial published October 15, 2025. A custom skill is a directory of instructions and optional files that teaches Claude an organization's workflows.

*Symptom.* A notebook or script that created a skill earlier is run again, and `client.skills.create` now conflicts with a skill that is already there.

*Cause.* Two custom skills cannot share a display title, the human-readable name passed as `display_name`. A skill left over from an earlier session still holds the title that the new upload asks for.

*Diagnosis.* List the custom skills in the workspace and look for the title. The skills are in the response's `.data`, and each has `id`, `display_name`, `latest_version_id`, `created_at` and `updated_at`.

```python
skills_response = client.skills.list(source="custom")
for skill in skills_response.data:
    print(skill.id, skill.display_name, skill.updated_at)
```

*Fixes.* There are three ways forward:

1. Delete the old skill and upload again. This clean-slate approach is the recommended one for testing.
2. Upload under another title, for instance by adding a timestamp or a version number to the name.
3. Keep the existing skill and update it with a new version.

The first fix is one call, given the ID found in the listing:

```python
client.skills.delete(skill_id)
```

*Warning.* Deleting a skill removes all of its versions along with it. When the earlier versions still matter, choose the second or third fix.